**Two standing rules for encouraged Claude work**

The "Encouraged" category in Claude Academy's example nonprofit AI use policy covers everyday work done in the organization's Claude account, on a Team or Enterprise plan. Two standing rules govern it. First, a person reviews anything before it goes outside the organization. Second, staff leave out names and identifiers when the task doesn't need them. The text is an example meant to be adapted by each nonprofit.